A freelance photographer has received a client agreement as a single Word file, and she wants a second copy that carries one remark about the cap. Nothing has been unzipped yet, and she wonders whether Claude must take the file apart before it can create the comment.

It does not have to. In the docx skill of the anthropics/skills GitHub repository, the helper `scripts/comment.py` accepts a `.docx` file directly. The input file comes first, the comment text follows, and `-o` names the output file:

```bash
python scripts/comment.py contract.docx "This cap is too low" -o annotated.docx
```

Here the script reads `contract.docx` and the result goes to `annotated.docx`. The skill recommends this mode when Claude will not also be editing `document.xml`. One step still remains: the comment is not visible until the markers that the script prints are added to `word/document.xml`.